To save money, a wedding-seating planner has Claude Fable 5.1 solve the first hard arrangement, then routes follow-up tweaks to Claude Sonnet 5.5 with the full conversation attached. The developer expected the cheaper model to inherit the reasoning about who cannot sit near whom.

That reasoning lives in thinking blocks, and Claude Fable 5.1's blocks are bound to the model that produced them. The only other models able to read them are Claude Mythos 5.1, Claude Fable 5.2 and Claude Mythos 5.2. Any other model, Claude Sonnet 5.5 among them, drops the blocks.

If follow-ups depend on that reasoning, they should stay on `claude-fable-5-1` or move to `claude-fable-5-2`, which reads the blocks on the Claude API and, where offered, Google Cloud Vertex AI. The two Mythos models are limited to verified organizations.